For a runbook page titled "no undo button," the on-call lead of a parts-catalog search assistant is listing Claude Console actions that need a second reviewer. Repair shops pay for their own Claude usage in the product through Linked billing, which is in beta on Claude Platform.

Two actions on the app belong on that list. The first is archiving its default workspace, the workspace where requests with customers' own access tokens run. Archiving revokes every OAuth token that runs in it and can't be undone, so once a customer is linked, the workspace should not be archived.

The second applies only if the app's **Permissions** tab lists the deprecated scope `org:billing_attribution`. Removing that scope is also permanent. The scope that new apps get for billing customers is `billing:attribution`.